Dana, the only in-house lawyer at a small software company, gets a note from marketing asking whether customer logos can go on the pricing page. She wants a short call that she can review and pass along, not pages of analysis.

She uses the `is-this-a-problem` skill from the product-legal plugin in anthropics/claude-for-legal, Anthropic's GitHub repository. The question itself is the argument:

```
/product-legal:is-this-a-problem "Can we use customer logos on the pricing page?"
```

The skill tells Claude to answer in one minute with one of three calls: ✅ Fine, ⚠️ Needs a look, or 🛑 Hold. The call comes with one sentence explaining why. When the call is ⚠️ or 🛑, Claude must also name the next step. The plugin treats the result as a draft for attorney review, so Dana still verifies it and makes the decision.